**A vault hides a key but does not shrink its power**

Whatever a vaulted key permits, an agent on Claude Managed Agents (beta) can do. The place to narrow it is the service that issued the key, by giving it only the permissions the task requires. Consider an agent that only reads code in a mounted GitHub repository. It has no need to push, so its token should lack write access, because code in the sandbox can use that token from the start of the session to its end. For this, use a fine-grained token with minimum permissions.